Suppose a team has drafted two model conversations for its support bot on the Claude API and wonders whether that is enough. Anthropic's advice calls for more: no fewer than 4–5. Each one should reflect the exchange the team would most like a customer to have, and it may show a guardrail (a limit on the bot's conduct) being applied or a tool being called. Anthropic refers to these as sample "good" interactions, and its Python insurance chatbot keeps five of them in a string called `EXAMPLES`.